`sources` is a read-only attribute of `anthropic_beta_claude_tag_slack_channel`, the Anthropic Terraform provider's resource for a Slack channel set up for Claude Tag. For each setting it reports the settings level, such as the channel or its workspace, that the value in `settings` comes from. It has one entry for each of `enabled`, `environment_id`, `guest_policy`, `instructions`, `model` and `reply_mode`.